**`FileReadOutput` in the TypeScript Agent SDK**

`FileReadOutput` is the union type that the `Read` tool returns in the TypeScript Agent SDK. It delivers file contents in a format suited to the file type and is discriminated on `type`. The `"text"` variant has `content` with `numLines`, `startLine` and `totalLines`. `"image"` has `base64` data for JPEG, PNG, GIF or WebP. `"notebook"` has `cells`, `"pdf"` has `base64`, and `"parts"` has a `count` and an `outputDir`.

```typescript
import type { FileReadOutput } from "@anthropic-ai/claude-agent-sdk/sdk-tools";

// "text" | "image" | "notebook" | "pdf" | "parts"
type ReadKind = FileReadOutput["type"];
```